**Marketplace (Plugins API)**

A marketplace in the Claude Enterprise Plugins API is a container of plugins, the packages that extend Claude for an organization's members. Two properties describe each marketplace: an owner and a source. On the ownership side, the organization owns its marketplaces, and each member can also have personal marketplaces. The source tells where the plugins come from, which is either uploads or synchronization from a Git repository that the owner connected.